An OAuth app for Linked billing (beta) is a product's registration with Anthropic. A developer makes one by clicking **Create** on the OAuth apps page of the Claude Console and entering a name and a redirect URI. The redirect URI is the address in the product that receives the browser after a customer approves, and it must follow the redirect URI rules. The app ties that address to a client ID.